Sampling noise on a Claude eval can move a single pass by several points with nothing else changed; one recorded small-set example swung about 8 points, ±6 across repeats. For that reason the noise bar gets measured before the model × effort walk (the cell-by-cell search for a cheaper model and effort pairing) starts. There are two ways to obtain it: repeat runs of the incumbent configuration, or pass@k over existing results files. The figure gives the floor margin and the promotion rule a number to work with.